# True or false: five claims about moving to Claude Fable 5.2

**1. "An advisor that worked with Claude Opus 5 can stay as it is."** False. In the advisor tool (beta), the executor is the model doing the task and the advisor is the model advising it. Claude Opus 5 and Claude Fable 5.1 are both valid advisors for a Claude Opus 5 executor, but either one triggers a 400 error under a Claude Fable 5.2 executor. Change the advisor's `model` to `claude-fable-5-2` or `claude-mythos-5-2` along with the executor.

**2. "Handing a conversation from Claude Fable 5.2 to Claude Opus 5 causes an error."** False. The request succeeds. The cost is context: whether a router or a fallback made the switch, later turns run without Claude Fable 5.2's thinking blocks.

**3. "Any model may appear in `fallbacks`."** False. An explicit list should contain only targets permitted for Claude Fable 5.2. The parameter is in beta on the Claude API and Claude Models on Google Cloud (Anthropic managed). Code should also handle every `stop_details.category` value.

**4. "Code that builds `messages` itself needs a dedicated test."** True. Edits to earlier turns invalidate Claude Fable 5.2's thinking blocks. Run the test for such edits against `claude-fable-5-2`, resolve all `prefix_binding_mismatch` entries, and only ever add to the end of the history.

**5. "Claude Opus 4.8 code can reuse the Claude Opus 5 migration steps."** True, with additional steps specific to Claude Opus 4.8. The reuse works because both models accept `thinking: {type: "disabled"}`, forced tool choice and the `computer_20251124` tool. Both also return text between tool calls as `text` blocks, and both are offered under legacy zero data retention (Legacy ZDR) arrangements.